**A pasted token with a trailing newline in an MCP server config**

Copying a token into an MCP (Model Context Protocol) server's `headers` can bring an invisible newline along. Claude Code uses the value exactly as written, since it doesn't trim configuration values; only a manual edit removes the extra characters. It does check for the problem in `command`, `url`, every `args` entry, and the values and key names in `env` and `headers`. Run `claude mcp list` or open `/mcp` to see which fields are affected, with their contents withheld, in a warning like `Leading or trailing whitespace in: headers.Authorization`.